**Google-managed Claude: which API do I use for search results?**

*New here, and a bit lost because Google Cloud seems to have two Claude offerings. Ours is the one Google manages.*

Use the Messages API. For Claude Models on Google Cloud (Google managed), `search_result` blocks, which let Claude cite text you supply, are available on all models, and the Messages API is the sole API listed for the feature. Amazon Bedrock, Amazon Bedrock (bedrock-runtime), and Microsoft Foundry are in the same position: every model, Messages API only.

The other Google offering, Claude Models on Google Cloud (Anthropic managed), differs. It lists search results for both the Messages API and Managed Agents, as do the Claude API and Claude Platform on AWS.